**How to collect `input_transformations` from a Messages API stream**

The beta Messages API reports dropped or mismatched thinking blocks in an array called `input_transformations`, provided the request carries `anthropic-beta: thinking-binding-controls-2026-08-01`. In a stream, two events can deliver it.

1. Read the first copy from `message_start`. That event holds a `BetaMessage` in its `message` field, and the array is on that message.
2. Watch each `message_delta`. Its fields are `delta` (containing `container`, `stop_details`, `stop_reason` and `stop_sequence`), `usage`, `context_management` and, optionally, `input_transformations`.
3. If the array appears again, replace your copy. The last copy is the one to use, and after a mid-stream server-side model fallback it lists the entries for the model that served the response.
4. Keep the two known types, `thinking_dropped` and `thinking_mismatch_allowed`, and skip anything else, because new types may be added.

This plain Python function works on events already parsed from JSON into dictionaries:

```python
KNOWN = {"thinking_dropped", "thinking_mismatch_allowed"}

def final_transformations(events):
    latest = []
    for event in events:
        copy = None
        if event["type"] == "message_start":
            copy = event["message"].get("input_transformations")
        elif event["type"] == "message_delta":
            copy = event.get("input_transformations")
        if copy is not None:
            latest = copy
    return [(e["type"], e["path"], e["reason"])
            for e in latest if e["type"] in KNOWN]
```

The test is `is not None` so that a later `[]` still replaces an earlier list. Token counts in the `message_delta` event's `usage` call for replacement as well: `input_tokens`, `cache_creation_input_tokens`, `cache_read_input_tokens` and `output_tokens` are cumulative.